Hana hosts several Claude Agent SDK agents for different departments of a publishing house, each in its own Docker container on one server. She has already dropped capabilities and removed network access. Two worries remain: what an escaped process could do on the host, and whether one container could attack its neighbor.

Two additional hardening options address these, and they apply to containers running Claude Code as well. `--userns-remap` maps the container's root user to an unprivileged user on the host, which limits the damage from a container escape. It requires Docker daemon configuration, so Hana plans a change to the daemon for it. `--ipc private` isolates inter-process communication to prevent cross-container attacks:

```bash
docker run --ipc private agent-image
```

She adds this option alongside her existing hardening flags for each department's container.